Each time a smart-home assistant's device hub reconnects, it reports a different tool list, and `set_thermostat` sometimes returns with new wording. The assistant runs on Claude Fable 5.2, and its developer hoped to announce these updates as additions instead of editing what was already sent.

Preserved thinking records the set of `tools` in each `thinking` block's `signature`, so rewriting the list invalidates earlier reasoning. Under `mid-conversation-tool-changes-2026-07-01`, `tool_addition` is by reference. It cannot express the same tool with a different description, and a connector that re-lists on reconnect has no natural append-only form.

The `inline-tools-2026-09-15` beta solves this where it is available: send the changed definition by value. Where it is not available, the recommendation is to freeze each tool's text for the life of the conversation and replay it, stale but valid.